**Q: What metadata is worth keeping on nodes and edges, and which extracted relations get thrown out?**

In the Claude Cookbook knowledge graph guide (Python with NetworkX), every node stores its entity type, a description, the deduplicated list of documents that mention it (`source_docs`) and a count (`mentions`). Every edge stores its predicate and the document it came from.

A relation becomes an edge only when both endpoints resolve to canonical names and those names differ. Here `G` is an `nx.MultiDiGraph()` and `alias_to_canonical` maps raw names to canonical ones:

```python
for r in raw_relations:
    src = alias_to_canonical.get(r["source"])
    tgt = alias_to_canonical.get(r["target"])
    if src and tgt and src != tgt:
        G.add_edge(src, tgt, predicate=r["predicate"], source_doc=r["source_doc"])

for n in G.nodes:
    G.nodes[n]["source_docs"] = sorted(set(G.nodes[n]["source_docs"]))
```

Relations with an unresolved endpoint, and self-loops, are skipped.